During an hour-long outage of its container registry, an online retailer saw its catalog-cleanup agent stall: no new session got a pod, even though the nodes had run the same image that morning.

That is the default for self-hosted Claude Managed Agents on Kubernetes. Sandboxes, the pods that run an agent's shell and file tools, can't start while your registry is down. To use images already on the nodes, set `image.pullPolicy` to `IfNotPresent` in `cma-values.yaml`, the values file of the sandboxes chart:

```yaml
image:
  registry: us-docker.pkg.dev/my-project/cma
  pullPolicy: IfNotPresent
```

The policy comes with one rule: never reuse a tag. If the retailer pushes a different sandbox image under a tag that nodes already hold, those nodes keep running the old image.